A university library's catalog server works out its own public address from incoming request headers. Once Claude calls it through a tunnel, the URLs it produces name an internal machine. The developer had expected `X-Forwarded-Host` to arrive.

It won't. The proxy of an MCP tunnel in Claude Enterprise strips these request headers, along with similar ones:

- `Cookie`
- `Forwarded`
- `X-Forwarded-*`
- `X-Real-IP`

The proxy also adds no forwarding headers of its own. `Host` doesn't help either, because it holds the host and port of the route's internal URL.

A Model Context Protocol (MCP) server that derives its public URL from `Host` or from forwarding headers needs the tunnel hostname set in its own configuration. The developer enters that hostname in the catalog server's settings so that it no longer depends on request headers for the value.